Factory builds AI coding agents for the enterprise. For Factory, the effort setting, which determines how much a model reasons, checks and explores before answering, affects both what customers pay and how long they wait. Zimu Li, Member of Technical Staff at Factory, described the company's rule: "We default to the reasoning level that best balances cost and results." Historically, that level has been a high effort setting.